A solo developer runs a houseplant-swap community with one Claude agent that matches offers to requests. The site deploys with a small shell script, and nothing in the project uses an infrastructure-as-code tool. A friend suggests learning Terraform just to keep the agent's setup under control.

For a project like this, the Anthropic CLI is the better fit. Its `ant apply` command is the recommended way to manage Claude Managed Agents resources when a project doesn't already use Terraform:

```sh
ant apply
```

The recommendation turns on that condition. An official Terraform provider exists, `anthropics/anthropic`, but it is in beta with breaking changes expected, and using it involves Terraform 1.11 or later, a `required_providers` entry, a provider block and a committed `.terraform.lock.hcl`. This project has none of those pieces yet.